**How an `/eval-builder classifier` eval works**

`/eval-builder classifier` tests a custom Claude Approvals classifier in Claude Code by comparing its answers with yours. Claude helps you choose past pull requests to use as cases. For each one, you state the answer that the classifier should give. The eval then runs the classifier on those pull requests and reports how many of its answers were right. The feature is in public beta, and it requires a classifier whose `outputs` key uses `criteria` or `ordinal` types.